**Q: Which of Claude's tool calls make the `/diff` pane in Claude Code update, and do failed ones count?**

That depends on the tool. The diff mod refreshes an open pane after an `Edit`, `Write` or `NotebookEdit` call only if it landed, meaning it was neither refused nor failed. After `Bash` or `PowerShell`, it refreshes for any command that was not refused, including failed and interrupted ones.

The main loop's first landed edit does more. It pins the repository and asks to open the pane, provided the terminal has room, file checkpointing is on, and the session isn't a background session with `tui` set to `default`.